How many sandboxes does a genealogy research helper need if Claude both searches for records and opens archive pages? Its developer read that the newer web tools filter results by running code, and he is budgeting one sandbox declaration per tool.

He needs to declare none. The `_20260209` and later versions of web search and web fetch in the Claude API use code execution internally for dynamic filtering. When that filtering runs, the API provisions code execution for the request automatically, and both web tools share one execution container. A definition like this needs no `code_execution` tool beside it:

```json
{
  "type": "web_search_20260209",
  "name": "web_search"
}
```

Should he include a `code_execution` tool anyway, it has to be `code_execution_20260120` or later. The API rejects older code execution versions when they appear in a request alongside these web tool versions.